**Getting the results of a Message Batch**

Reading a batch's results in the Claude API involves a second request after the lookup. The first one, `GET /v1/messages/batches/{message_batch_id}` (Retrieve a Message Batch, listed under beta), gives back a description of the batch and does not include the results. Inside that description is a URL, and requesting it is how the results are accessed. The response field that carries this address is named `results_url`.